A physics student setting up Claude Code on a Mac in his lab tries to add `~/.local/bin` to his PATH, the list of folders the shell searches for commands. The terminal answers `zsh: permission denied: /Users/you/.zshrc`, with his own username in the path. He wonders whether Claude Code itself is broken.

The message is about his shell configuration file: his account can't write to it. A Bash user meets the same problem as `bash: /home/you/.bashrc: Permission denied`. The first step is to learn who owns the file:

```bash
ls -l ~/.zshrc
```

If the error names a different file, such as `.bashrc`, that file goes in the command instead of `~/.zshrc`. The owner is the third field of the output. Whether that field shows his own account or another user, such as `root`, decides which repair applies.